`omitzero` is the Go 1.24+ `encoding/json` struct tag option whose semantics the Anthropic Go SDK follows for request fields. Whether a zero value reaches the Claude API depends on whether a field has that tag. Required primitives, such as an `int64` or a `string`, and a required `time.Time` do not have it: they are tagged `api:"required"` without `omitzero`. As a result, the SDK sends their zero value in the request body or query. In this illustrative snippet, `X` is a required field of `anthropic.Point`:

```go
Point: anthropic.Point{
	X: 0, // required field will serialize as 0
},
```